The browser use tool is one of the capabilities that Claude Haiku 5.5 adds relative to Claude Haiku 4.5. It is classed as new, not as a breaking or changed behavior, and existing code needs no modification because of it. An application migrating from Claude Haiku 4.5 to Claude Haiku 5.5 on Claude Platform therefore has no required step tied to the browser use tool, although breaking changes elsewhere, such as the error from `computer_20250124`, do need attention.